A student running three Claude Code sessions wants one to pass a note to another, but she isn't sure which ones can see each other or what name her current session goes by.

The `/list-agents` command in Claude Code answers both questions:

```text
/list-agents
```

Its rows show the sessions Claude can reach with cross-session messaging, the feature that lets Claude send text from one of your sessions to another (v2.1.224 or later on macOS and Linux, including WSL 2; v2.1.234 or later on native Windows). When the first line is present, it gives the current session's own name, which is what other sessions use to message it. The command is for her own information. Nothing has to be run before asking Claude to send, since Claude locates the target itself.